An agent's version history in the Claude Managed Agents beta does not grow when one of its sessions is reconfigured midway. A developer might connect an MCP server or change a permission policy on an `idle` session and then look at the stored agent: it has the same version and the same configuration as before. Only the session that was edited runs with the new setup. Changes of this kind, made with `sessions.update()`, are session-local overrides.